Screenwriters using a scene-outlining app liked a sidebar that showed the structural notes of a second model, `claude-opus-4-8`. The developer then moved the main model to `claude-sonnet-5-5` and got a 400. Trying `claude-opus-4-7` and `claude-sonnet-5` as the second model changed nothing.

The app uses the Claude API advisor tool (beta), in which an executor (the request's `model`) consults an advisor. A `claude-sonnet-5-5` executor returns a 400 when paired with a Claude Opus 4.8, Opus 4.7, Opus 4.6, Sonnet 5 or Sonnet 4.6 advisor.

Choosing an accepted advisor, such as `claude-opus-5-5`, clears the error but leaves the sidebar empty. Every advisor that Claude Sonnet 5.5 accepts returns `advisor_redacted_result`, whose `encrypted_content` can be replayed but not read. The developer must either drop the sidebar or use an executor that accepts the plaintext `claude-opus-4-8` advisor, such as `claude-sonnet-5`.